Contributors to an open-source flashcard maker keep skipping the tests, since running them means calling Claude for real. The maintainer wants canned replies, plus proof that the code builds the right request.

Both come from `MockHttpClient` in the Anthropic Rust SDK (beta). Enable it with `cargo add anthropic --features test-util` and import it from `anthropic::transport::mock`. The mock serves responses that the test has queued, and it records each request for later checks:

```rust
let api = MockHttpClient::new();
api.push_message(Message::mock("Hi!"));

let question = MessageParam::user("Hello, Claude");
let params = MessageCreateParams::builder()
    .model(Model::ClaudeOpus5_6)
    .max_tokens(1024)
    .messages([question])
    .build();
let message = api.client().messages().create(params).await?;

assert_eq!(message.text(), "Hi!");
assert_eq!(api.last_request().json()["max_tokens"], 1024);
```

`push_message()` queues the reply, and `api.client()` supplies a client backed by the mock. The first assertion checks what was served. The second uses `last_request().json()` to check what was sent.